A developer maintaining a Java research assistant for a real estate agency has been trimming long conversations with her own code and wants to try the platform's early-access feature for editing context. Her existing requests use the standard message classes, and she isn't sure what to change.

Context editing is a beta feature of the Claude API, meaning it is offered before general release. The Anthropic Java SDK enables it through `client.beta()` together with a beta header added by `.addBeta()`:

```java
import com.anthropic.client.AnthropicClient;
import com.anthropic.client.okhttp.AnthropicOkHttpClient;
import com.anthropic.models.beta.AnthropicBeta;
import com.anthropic.models.beta.messages.BetaMessage;
import com.anthropic.models.beta.messages.MessageCreateParams;
import com.anthropic.models.messages.Model;

void main() {
    AnthropicClient client = AnthropicOkHttpClient.fromEnv();

    BetaMessage message = client.beta().messages().create(
        MessageCreateParams.builder()
            .model(Model.CLAUDE_OPUS_5_6)
            .maxTokens(1024L)
            .addBeta(AnthropicBeta.CONTEXT_MANAGEMENT_2025_06_27)
            .addUserMessage("Hello, Claude")
            .build());
}
```

The imports matter. `MessageCreateParams` also exists in `com.anthropic.models.messages`, but this call takes the class from `com.anthropic.models.beta.messages`, the package that also holds the return type `BetaMessage`. The bare `void main()` is the JDK 25 compact source form.